**Memory and Chat and Cowork unified in a Claude Desktop migration**

**Memory** and **Chat and Cowork unified** are Claude Enterprise settings in **Organization settings > Capabilities**. An admin turns on both so that tasks can use each user's memory after Claude Desktop migrates from a cloud provider, and users then turn on memory for themselves. **Chat and Cowork unified** has further effects. With it on, Claude Desktop moves each user's local projects to their Claude account, and it can move their scheduled tasks in the Claude tab to the cloud.